**Moving to the next page of Claude Tag Bundles**

When an organization has more Claude Tag Bundles than one Claude API response holds, the response's `next_page` field contains a string. Copy that string unchanged into the following request to continue the listing, and stop once `next_page` is null, which marks the last page. This is cursor pagination, and the beta List Bundles endpoint (`GET /v1/organizations/claude_tag/bundles`) receives the opaque cursor through its optional `page` query parameter.